The `Source` property of an `ImageBlockParam` tells the Claude API where an image comes from. In the C# SDK it holds one of three types. `Base64ImageSource` contains the image itself as inline base64 data, `UrlImageSource` contains a URL, and `FileImageSource` contains an id from the Files API. The block sits in the message's `List<ContentBlockParam>`.

```csharp
new ImageBlockParam { Source = new Base64ImageSource { Data = imageData, MediaType = MediaType.ImagePng } },
new ImageBlockParam { Source = new UrlImageSource { Url = "https://example.com/logo.jpg" } },
```